The beta header value `managed-agents-2026-04-01` belongs to Claude Managed Agents. A developer working on Amazon Bedrock, on Claude Models on Google Cloud (Anthropic managed), on Claude Platform on AWS, or directly on the Claude API can use this feature. Whichever of those platforms the developer picks, Claude Managed Agents is offered there in beta.